# Worked example: a quiet Cowork project and a pending reminder

Priya's organization deploys Claude Desktop with its own model provider and has set a period after which old chats and tasks are deleted. Scheduled tasks are allowed. Priya has a Cowork project for supplier reviews that she is about to leave alone for a long while.

**Step 1: she asks for a reminder.** In one of the project's tasks she asks Claude to remind her on a later date to request new quotes. At that time Claude will continue in this same conversation. She could have asked in a project thread instead, and Claude can set reminders for itself in either place, such as one to check on a download.

**Step 2: the period passes with no use.** Ordinarily, once nobody has used a project for that long, Claude Desktop deletes its chats and tasks and the files that Claude saved in them outside her folders. Her reminder is still to come, so the chats and tasks are kept.

**Variation: a scheduled task instead.** A scheduled task that is on would protect the chats and tasks too, unless her organization had turned off scheduled tasks. Its past runs would still be removed one at a time by age, unless the project coordinator is on and can run on her computer.

**Variation: nothing pending.** With no upcoming reminder and no scheduled task that is on, the chats and tasks would be deleted. Priya would still have the project, with its instructions, memory, and other files.